A QA tester at a software company notices that a custom tool's name is spelled with a capital letter in the tool itself but entirely in lower case in the agent's list of tools allowed to supply links. He asks whether the two spellings count as the same tool.

They do not. In the `anthropic_beta_agents` data source of the Anthropic Terraform provider (public beta), every entry in the two lists under `client_tool_results` has a read-only string `name`, the name of the tool:

```
items.tools.agent_toolset_20260401.configs.web_fetch.url_sources.client_tool_results.except.tools
items.tools.agent_toolset_20260401.configs.web_fetch.url_sources.client_tool_results.only.tools
```

`except.tools` holds tools whose results do not contribute URLs for `web_fetch`, and `only.tools` holds those whose results do. In both lists the name is compared exactly, so upper and lower case letters are different. The tester's two spellings are treated as two different names.